# Postmortem (illustrative): a catch-all handler repeated an MCP tool call

**What happened.** A Python service using the Claude API sent a request to `claude-opus-5-5`, which refused after producing `mcp_tool_use` blocks. The service uses fallback credit (beta, header `fallback-credit-2026-07-01`), which discounts a retry on another model when the refusal's token is attached. The token-bearing retries to `claude-opus-4-8` returned 400 errors, the service resent without the token, and the tool ran a second time.

**Causes.** The tokenless retry was queued unconditionally. The loop also caught `Exception`, so it treated every error as a reason to simplify. That is wrong for a 529 error saying redemption is temporarily unavailable: the token is kept, and the SDK retries that error.

**Fix.** The corrected code follows Anthropic's recovery example, which pairs the same two models. Here `attempts` holds (messages, token) pairs, and `send` wraps `client.beta.messages.create`.

```python
types = {block.type for block in response.content}
if types.isdisjoint({"server_tool_use", "mcp_tool_use"}):
    attempts.append((messages, None))

numbered = enumerate(attempts, start=1)
for index, (retry_messages, retry_token) in numbered:
    try:
        response = send("claude-opus-4-8", retry_messages, retry_token)
        break
    except anthropic.BadRequestError:
        if index == len(attempts):
            raise
print(response.model)
```

Only `anthropic.BadRequestError` advances the loop, and the first success ends it. Because counting starts at 1, `index == len(attempts)` identifies the last attempt, whose error is re-raised. Printing `response.model` shows which model produced the final answer.

**New behavior.** When `server_tool_use` or `mcp_tool_use` blocks are present, the final 400 error reaches the calling code, which shows the cost or asks for confirmation before the tools run again.